IAM role restoration for a customer-owned Amazon S3 bucket in Enterprise Frontier Safeguards (EFS, beta) has a single goal: the roles end up exactly as they were before something removed Anthropic's access. The method follows the tool that created them, which is CloudFormation, Terraform, or your own tooling. For CloudFormation, three actions are off limits: deleting the stack, updating the stack, and creating a second stack for the bucket. Contact your Anthropic account team at once instead.